`exclude_tools` is a list of tool names that tool result clearing (`clear_tool_uses_20250919`) leaves alone. The tool uses and the results of every listed tool are never cleared, which is useful for preserving important context. The option has no default value. Tool result clearing is one of the Claude API's context editing strategies, available in beta with the `context-management-2025-06-27` header. This Python edit protects the `web_search` tool:

```python
{
    "type": "clear_tool_uses_20250919",
    "exclude_tools": ["web_search"],
}
```